**Q: Does the Anthropic C# SDK's download method take a destination path? I expected to pass a filename and have the Claude Files API content saved there.**

`client.Files.Download` takes the file ID and returns an `HttpResponse`; saving to disk is a step you write yourself with standard .NET streams. Keep the response in a `using` declaration, open its body with `ReadAsStream()`, create the local file, and copy one stream into the other:

```csharp
using System.IO;
using Anthropic;

AnthropicClient client = new();

using var download = await client.Files.Download("file_011CNha8iCJcU1wXNR6q4V8w");
await using Stream body = await download.ReadAsStream();
await using FileStream target = File.Create("output.csv");
await body.CopyToAsync(target);
```

The destination path belongs in `File.Create`, and `CopyToAsync` moves the bytes into `output.csv`. This code runs on SDK 12.41.0 or later, where `client.Files` is called without a beta header.